**Can PHI go in a JSON schema for Claude structured outputs?**

*Structured outputs are HIPAA eligible, so I figured every part of the request can hold protected health information, schema included. Correct?*

That's mistaken. Structured outputs in the Claude Messages API (`/v1/messages`) are eligible for HIPAA readiness, but protected health information (PHI) must not be included in JSON schema definitions.

The schema is handled differently from the conversation. Your prompts and Claude's outputs are not stored, while the JSON schema is cached for up to 24 hours since last use. Strict tool use (`strict: true` on tools) uses the same grammar pipeline. Before sending PHI through any feature, also check Anthropic's HIPAA Implementation Guide for what your BAA covers.